The contents of a memory store in Claude Managed Agents (beta) are text documents, and the collection is optimized for Claude. Its scope is the workspace. What goes into it is knowledge an agent will need again after the current session is over. Four typical kinds are user preferences, project conventions, mistakes the agent made earlier, and domain context. Because a session starts with a fresh context by default, the store is what carries these from one session to another.